`KeyError: 'IDENTITY_ENDPOINT'` stops a factory's maintenance-log summarizer on its first run on an Azure VM. The developer had borrowed token-fetching code from a colleague's App Service project in order to reach the Claude API through Workload Identity Federation.

VMs and VM Scale Sets use another endpoint, the Azure Instance Metadata Service (IMDS), with its own header and API version. This Python function returns the managed identity's Microsoft Entra token:

```python
import requests

def fetch_entra_token() -> str:
    response = requests.get(
        "http://169.254.169.254/metadata/identity/oauth2/token",
        headers={"Metadata": "true"},
        params={"api-version": "2018-02-01", "resource": "api://<APP_ID>"},
        timeout=5,
    )
    response.raise_for_status()
    return response.json()["access_token"]
```

Replace `<APP_ID>` with the client ID of the app registration that represents the Claude API audience. A machine with several user-assigned identities should add `client_id=<IDENTITY_CLIENT_ID>` to the params to select one. The function is then passed to the Anthropic SDK as `identity_token_provider`.